**A teammate says the built-in tools in Claude Managed Agents will keep editing files on our server, just as they did under the Claude Agent SDK. True?**

That describes the Claude Agent SDK only, where built-in tools execute in your process and touch your filesystem. Claude Managed Agents (beta) offers the same tools, but runs them inside the session sandbox, working against `/workspace`. You turn them on by adding the toolset `{"type": "agent_toolset_20260401"}` to the agent, as in this Python example:

```python
from anthropic import Anthropic

client = Anthropic()

agent = client.beta.agents.create(
    name="repo-helper",
    model="claude-opus-5-6",
    tools=[{"type": "agent_toolset_20260401"}],
)
```

Since the tools see the sandbox rather than your disk, any local files the agent needs to read have to be uploaded or mounted as session resources.